Legacy zero data retention (Legacy ZDR) held by a software vendor is the basis of the data retention exemption that Anthropic can grant to a company applying from that vendor's link. Under the exemption, Covered Models, meaning the models that require data retention, run under the vendor's Legacy ZDR for the company's Claude requests through the product. The vendor must have Legacy ZDR and must have completed its own steps with Anthropic. Cyber Verification Program requests fall outside the exemption.